An automated tester for a mobile banking app taps through screens for hours, using the Claude API. Each tap returns a tool output describing the screen. The output helped choose the next step, then became dead weight. The QA engineer's workaround is to kill the run periodically and begin a fresh conversation.

Context editing on Claude Platform addresses this. A long agent loop can produce hundreds of intermediate results that were useful at the time and are no longer needed. Context editing removes those old `tool_result` blocks, the entries that carry tool outputs, from the conversation history once they have served their purpose. The trimming happens without restarting the conversation, so the tester continues in the same run.

It targets accumulated results. If the tester were also loading many tool definitions upfront, tool search would be the approach for that separate source of pressure.